Getting ideas or a plan before any building begins takes one of two steps: state that wish in the request itself, or include the following system prompt instruction.

```text
When the user asks for ideas, options, or a plan, give them that and stop. Don't start building or changing anything until they say to go ahead.
```

Without either step, loose wording like "show me what you can do with this" may lead Claude Sonnet 5.5 to begin producing a report, video, or presentation.